**Q: One thread in our Slack group DM has turned into a side discussion among us humans. Can I hush Claude there without changing anything for the rest of the chat?**

Yes. Claude Tag has a mute command for a single thread. In a thread that started with an `@Claude` mention, send:

```text
@Claude !mute
```

Replies in that kind of thread reach Claude without another mention, which is why muting is useful there. `!mute` works on one thread at a time, so send it in each thread that you want quiet.

Quieting the whole group DM (a Slack direct message among several people) is a different step. For that, you ask Claude at the top level to reply only to mentions and select **Confirm** on the card that it posts.